**Q: What if a sandbox pod comes up but never picks up its job? Is the work lost?**

A: It goes back to the queue. With `cma-dispatcher` (anthropics/anthropic-cli), the pod's `fetch` container collects the job by calling `GET /work-item`. The dispatcher acks (acknowledges) the item in the CMA work queue only after that call succeeds, and it stamps `anthropic.com/last-active` on the session's claim.

When the pod doesn't ask within the handoff wait (`-handoff-wait`, `120s` by default), the dispatcher drops its assignment and leaves the item for the queue to redeliver. The poll's reclaim window is twice the handoff wait. If an item is redelivered while its pod still holds it, the dispatcher acks it at once.